**Q: Web search and code execution in Claude for Excel via a gateway or cloud provider: yes or no?**

There's no single answer for every deployment. When the Claude for M365 Office add-ins run through a third-party platform, meaning Amazon Bedrock, Google Cloud Vertex AI, Microsoft Foundry or an LLM gateway, the availability of web search and code execution depends on where your organization's gateway or cloud provider sends requests. Your IT admin selects the connection path during deployment, so ask them where requests go.

These two features differ from dictation, working across apps, and icon search in PowerPoint, which aren't available through third-party platforms at all. For those three, ask your admin about signing in with a Claude account.